**gpg errors when checking the Claude Code apt key**

`gpg --show-keys /etc/apt/keyrings/claude-code.asc` can print an error in place of the fingerprint during Claude Code apt setup on Debian or Ubuntu. `No such file or directory` and `no valid OpenPGP data found` both mean the download failed or returned the wrong content; confirm the network reaches `downloads.claude.ai` and download again. `Permission denied` means the key was saved readable only by root. Since apt reads the key as a non-root user, `apt update` would fail with `is not signed`. Fix the permissions, then rerun gpg:

```bash
sudo chmod a+r /etc/apt/keyrings/claude-code.asc
```